The last known-good version of an Agent Skill is the target of an enterprise's rollback plan. The plan has a standing part and a triggered part. The standing part is to maintain the previous version as a fallback whenever a new one is released. The trigger is a new version failing evaluations in production, and the response is to revert to the last known-good version immediately.